The buyer for a pet supplies shop on Horoshop (Хорошоп) must place a supplier order by Friday. Some cat food vanishes in days, while a row of leashes hasn't moved in a long time, and she wants to order from real numbers rather than memory.

She can turn to control-stock, a skill in the Claude marketplace plugin Store Manager for Horoshop by MakeBox. According to the listing, it uses recent orders and current stock to find Horoshop products in three states: running out, already sold out, or not selling. It also prepares a purchase list. The trigger phrases, meaning wordings the skill is meant for, include "what to reorder" and "що закінчується". Typing either one in chat asks for the check, and the purchase list gives her a starting point for Friday's order.